A student's client has been sued in federal court, and the student is weighing whether to answer or to ask the court to dismiss, hoping the second route comes with a later due date. The federal table in the Claude for Law School Clinics plugin's Illinois bands file, `legal-clinic/references/plausibility-bands/IL.md`, lists the same window for both. A federal civil answer under FRCP 12(a) has a typical range of about 21 days after service, or 60 or 90 days if service is waived, with a note to confirm by service method. A motion to dismiss or other Rule 12 motion under FRCP 12(b) is listed as "Same as answer window" and is filed in lieu of the answer. These ranges are plausibility windows, and the citations need verifying, so the student checks how the client was served and recomputes from the rule.